An `await foreach` loop over `client.Messages.CreateStreaming(parameters)` doesn't wait forever by default. In the Anthropic C# SDK, once the stream has begun, 5 minutes without any incoming data makes it fail. A developer who wants a different allowance, or none, changes the option named `StreamIdleTimeout`. It is accepted on the client and in `WithOptions`, and `Timeout.InfiniteTimeSpan` means no limit. Below, `parameters` is a `MessageCreateParams` and only this stream is affected:

```csharp
await foreach (var chunk in client
    .WithOptions(options => options with { StreamIdleTimeout = Timeout.InfiniteTimeSpan })
    .Messages.CreateStreaming(parameters))
{
    Console.WriteLine(chunk);
}
```